The Claude Code debug log line `settings.read: refused to the engine` shows, in parentheses, the reason a mod's `settings.read` hook gave when it refused with `{ deny: reason }`. If a search of your own mod's code doesn't turn up that reason, look at the other mods you run. Turn them off one at a time until you identify the one that refused. A mod that your organization deployed is handled differently: ask your administrator to turn it off.